A sailing-charter agent logs boat handover notes, and stopping its container mid-job loses them. The company maintains per-session images in three languages and wants one shutdown recipe for each.

On self-hosted Claude Managed Agents (beta), `EnvironmentWorker` installs no signal handlers. A cancelled worker still uploads changed memory-store files, while a killed one runs no teardown, so each entrypoint converts SIGINT and SIGTERM into cancellation.

Python cancels the task:

```python
task = asyncio.create_task(EnvironmentWorker(client, workdir="/workspace").handle_item())
loop = asyncio.get_running_loop()
for signum in (signal.SIGINT, signal.SIGTERM):
    loop.add_signal_handler(signum, task.cancel)
with contextlib.suppress(asyncio.CancelledError):
    await task
```

TypeScript passes `signal: controller.signal` in the worker's options and aborts the controller:

```typescript
process.once("SIGTERM", () => controller.abort());
process.once("SIGINT", () => controller.abort());
```

Go builds its context with `signal.NotifyContext(ctx, os.Interrupt, syscall.SIGTERM)` and hands that context to `HandleItem`. After sending SIGTERM, the operator should allow at least 30 s before any hard kill.